**Q: How do I read the cost code off each row in Python without breaking on projects nobody tagged?**

Fall back to empty dictionaries at each level. In a row of the beta Usage and Cost Analytics API report by claude.ai project and project tag (Claude Enterprise), the project ID sits at `group.claude_project_id`, and the tag's value is nested at `group.tags.claude_project.<tag key>`. With `rows` returned by the Python SDK's `client.beta.organization.analytics.cost.list(...)` and the tag key `cost_code`:

```python
for row in rows:
    tags = row.group.tags or {}
    cost_code = tags.get("claude_project", {}).get("cost_code")
    print(f"{row.group.claude_project_id}, {cost_code}: {row.cost.amount}")
```

A tagged row gives a value such as `CC-4410`. When the row has no tag value, `cost_code` ends up as `None` and the loop continues.